**`visibility` update entry**

`visibility` is an entry type in the `updates` array of the Claude Compliance API's `environment_updated` activity. It records that the environment's visibility scope was changed. `previous_scope` gives the scope before the change and `current_scope` gives the scope afterward. Both fields are optional and nullable, and each takes `"account"`, `"organization"` or `"unspecified"`.

```json
{
  "type": "visibility",
  "previous_scope": "account",
  "current_scope": "organization"
}
```